Before building a pipeline that adds or rotates the secrets Claude uses from Slack, find out whether your organization is allowed to make those API calls. Being a Claude Enterprise organization, which the Claude Tag API beta requires, isn't always enough: some can't add or update Claude Tag Bundle credentials through the API, including those whose data is stored outside the US. They are known as organizations with restricted changes.